A fourth-grade teacher who recently moved schools asks Claude for Teachers for a fractions lesson. Earlier in the chat she pasted a TEKS code, and she wonders whether she must also spell out where she teaches.

The `k12-lesson-plan-creation` skill is written to pick this up. Its math reference, `references/math.md`, tells Claude to scan the conversation for a state signal before asking anything. Three kinds of signal count: a state name, a phrase such as "I teach in [state]", or state-specific codes such as TEKS, SOL, OAS or CA-CCSS.

When a signal is found, Claude is to store the state's name, pass it as the jurisdiction in the standard lookup in the Learning Commons Knowledge Graph (the connector that supplies academic standards), and update the default standards framework to match. Her pasted code is such a signal.